# Decision guide: which `sshTransport` value for Windows devices in Claude Desktop

The `sshTransport` key decides whether Claude Desktop on Windows reaches the host of an SSH remote session with the device's OpenSSH client or with the app's built-in SSH client. Match your goal to one of three choices.

**You want OpenSSH only for new hosts and new PCs.** Leave the key unset. From Claude Desktop 4.16336.0 on, new hosts use the OpenSSH client by default, and hosts that a device already connects to remain on the built-in client. Versions older than 4.16336.0 default to the built-in client for all hosts.

**You want OpenSSH everywhere.** Set the key to `system-openssh`, and existing hosts use OpenSSH along with new ones.

**You want the built-in client everywhere.** Set the key to `builtin`. Then look at `sshClientPath`, the key that names a specific SSH program. If its value begins with `%LOCALAPPDATA%\`, delete the key, because that combination makes SSH connections fail.

Two more points affect the decision.

*Where the setting comes from.* When the Enterprise Admin Console delivers the configuration, a client that isn't Microsoft's does not connect, and neither does a path that begins with `%LOCALAPPDATA%\`. An organization that relies on either one has to account for this before it configures devices through the console.

*What a trial of OpenSSH leaves behind.* Returning to `builtin` later is not a cleanup. Passwords saved while OpenSSH was active are still there, entries added to the user's `known_hosts` file remain, and key files keep their tightened access lists.